**A pilot meant for one channel**

Rafael, an operations director at a freight broker, wants to try Claude on the company's BigQuery shipment tables with the pricing team alone before anyone else sees it. His plan is to save the connection now and sort out who gets it tomorrow.

That order is backwards in Claude Tag, the product that lets members mention `@Claude` in channels. The first credential added for a service such as BigQuery from the **Claude's connectors** tab is on in every workspace and channel as soon as it is saved. Clicking **Connect** would therefore let Claude query the granted datasets from all of the company's channels, well beyond the pricing team's. Since Rafael wants narrower reach, he needs to look into where a new connector applies before he saves it under **Organization settings > Claude Tag > Claude's connectors**.